**Q: Product wants a date for the roadmap. By when should Claude API calls leave our `limited` cloud sandboxes, and why do they succeed today?**

Put December 14, 2026 on the roadmap and finish before it. The date applies to Claude Managed Agents code that runs in a `limited` cloud sandbox and calls the Claude API, which rejects some of those calls. Before December 14, 2026, the API accepts many of the calls documented as failing from limited sandboxes, which can explain why yours still go through.

A call that works now can therefore still need to move. List every call that uses another organization's key and every call documented as failing with a key from any organization. Managed Agents is in beta and uses the header `managed-agents-2026-04-01`.